**I went through the Teams endpoints for Zoom Revenue Accelerator and it looks like every one of them needs an admin scope. Is that right, or did I miss some user-level ones?**

You read it correctly. In the granular-scopes reference of the Zoom plugin, part of Anthropic's knowledge-work-plugins repository, each Zoom Revenue Accelerator Teams endpoint shows a single OAuth scope ending in `:admin`. None has a plain, unsuffixed version and none has a `:master` version. That holds for reads as well as changes: Get Team Detail is `zra:read:team:admin`, List Team Members is `zra:read:team_members:admin`, and Create Team is `zra:write:team:admin`. The deal endpoints differ, since the same reference lists them with both a plain scope and an `:admin` one.